**Four practices for starting with Claude Code: Adam Ward's advice**

Adam Ward is a field marketer on Anthropic's marketing team. In an article dated August 24, 2026, he described using Claude Code to build a weekly digest, a personalized Slack message sent each Monday to Anthropic's sales reps, and he closed with four best practices drawn from that project. They are: start small with something you already do manually; write instructions in plain language and version each document; pilot with a small, committed group; and use feedback to improve the prompt by folding in each correction as an explicit rule.

The first practice concerns choosing a project. Ward suggests taking the repetitive task that consumes the most of your hands-on time and asking Claude to rebuild it. His reasoning is about evaluation: a person who has done the job by hand knows what good looks like, and so can judge what Claude produces.

The second practice concerns how to talk to Claude. Ward's instruction is to use ordinary language and to "brief Claude the way you'd brief a new colleague."

The third practice concerns the first audience. Ward's team tested the digest with a handful of account executives, the sales reps who receive it, chosen because the team knew they would put time into responding. Those testers helped detect errors and offered suggestions on how to expand or personalize the coverage.

The fourth practice takes what such readers report and writes it back into the prompt, one explicit rule for each correction.